**Q: I scan paper invoices to PDF before uploading. Am I right that Anthropic's ap-processor skill handles those like photos instead of like regular PDFs?**

Yes. The ap-processor skill, in Anthropic's Small Business plugin, notes that an uploaded PDF gives clean text extraction, with one exception: scanned PDFs are images, so the skill says to treat them as photos.

That matters because photos are a weaker input. The skill describes a phone photo of a paper bill as yielding "whatever the light allowed" and lists glare, cropping and skew as the problems to watch for. With photos, the skill says, fields tagged low-confidence are the norm, not the exception.